An agency uses Claude Opus 4.8 to draft front ends for two clients in the same week, giving no visual direction for either. The boutique hotel loves its page. The payments company rejects its transaction dashboard, saying it looks like a magazine.

Both drafts carry the default design style of Claude Opus 4.8: a warm cream background, serif display type and a terracotta or amber accent. That look reads well for editorial, hospitality and portfolio briefs, which explains the hotel's reaction. It is a poor fit for dashboards, dev tools, fintech, healthcare and enterprise apps, and the payments client is both fintech and a dashboard. The agency can keep the default for the hotel. For the dashboard it should override the style, either by writing a concrete design spec or by asking Claude Opus 4.8 to propose visual directions before building.